**Q: Is there a Claude plugin for 10x Genomics?**

Yes. It is called 10x Genomics Cloud, and it is listed in the Claude plugin marketplace at claude.com/marketplace/plugins/10x-genomics-cloud. The listing describes it as an extension that enables Claude to interact with the 10x Genomics Cloud platform, so the extension carries the same name as the platform it connects to. Its one-line summary reads "Interact with 10x Genomics Cloud platform", and the page has an "Add to Claude" link. According to the listing, the extension lets users work with single-cell analysis pipelines on the 10x Genomics Cloud platform through conversation with Claude.